A contact center director at a furniture retailer has two complaints on her desk. Her agents want help while they are in the middle of difficult calls, and her customers want answers by phone or chat without waiting for a person. She wonders whether one assistant could cover both.

Amazon Q in Connect is built for that pair of needs. It is the AI-driven customer service assistant of Amazon Connect, and it is powered by Claude. Anthropic's case study on the product describes two groups that it serves. The first is customer service agents, who need real-time support to resolve complex issues. The second is end-customers, the people contacting the business, who seek immediate self-service across voice and digital channels. The director's agents fall into the first group and her shoppers into the second.